**Does it matter where I click "create" for a Compliance API key?** *I figured the scopes were all that counted.*

The place of creation matters if your Claude Enterprise parent organization holds several linked organizations. On a new Enterprise Admin API key, Compliance API scopes such as `read:compliance_user_data` and `read:compliance_org_data` reach all linked organizations only if you create the key at admin.claude.com. A new key created anywhere else doesn't get that reach, even with identical scopes.

Roles limit this too. An organization owner can select Compliance API scopes only on a key for their own organization and needs to ask the primary owner for anything else. The scopes work only while the Compliance API is on.